Agronomists at a vineyard-management company ask whether they may label single Claude chats with a `parcel` tag. The developer has been answering such questions by trying each tag by hand and noting the result in a spreadsheet.

The List Project Tag Keys request answers it directly. Each tag has a field called `allow_on_chats_and_sessions`, and members can add the tag to chats and sessions when it's `true`. Java and PHP name the field `allowOnChatsAndSessions`, while C# and Go name it `AllowOnChatsAndSessions`. The request takes an Enterprise Admin API key with the `read:project_tags` scope.

If `parcel` shows `true`, the agronomists can use it. The Claude usage and cost endpoints (beta, header `analytics-usage-cost-2026-08-24`) can then include those chat and session tags in a report:

```
group_by[]=tags.claude_apps[parcel]
```